**Q: I attach a turn-scoped reminder after every single tool result on Claude Sonnet 5.5, and it seems to have little effect. More repetition should help, right?**

On Claude Sonnet 5.5 the advice runs the other way: send the reminder less often. That model might ignore a reminder that follows every tool result. A turn-scoped reminder is a `role: "system"` message with `clear_at: "next_user_message"`, part of the Messages API beta enabled by the `mid-conversation-system-clear-at-2026-08-21` header. Your application decides when to append one, so skip it on some rounds of the tool loop. Change only what you append from now on, and leave the copies already in `messages` untouched.